The bootstrap response is the configuration a Claude apps gateway returns to Claude Desktop at `/user/bootstrap`. The gateway derives much of it from the matched policy's `cli` or `code` block, which hold Claude Code settings, and from top-level gateway config in `gateway.yaml`. The derived parts include the model list, the disabled tools, the egress allowlist, and an OTLP endpoint for telemetry. Keys with no Claude Desktop equivalent are omitted, for example `hooks` and scoped permission rules like `Bash(npm *)`.